"Notes for You (internal — do not send)" is the closing block of the output template used by the /draft-response skill in Anthropic's customer-support plugin. It follows the drafted customer reply and has five items. "Why this approach" gives the rationale for tone and content choices, and "Things to verify" lists facts or commitments to confirm before sending. "Risk factors" flags anything sensitive, "Follow-up needed" lists actions to take after sending, and "Escalation note" says if someone else should review the response first.